**Q: Event history is coming up with no `AssumeRole` entries from Anthropic. I'm looking in the same region as my Enterprise Frontier Safeguards bucket. What am I missing?**

The region to use is `us-east-2`, so switch the AWS Console there if your bucket's region is a different one. For Enterprise Frontier Safeguards (beta) on Claude Platform on AWS, you open **Event history** in AWS CloudTrail in `us-east-2` to see who assumes the IAM roles that setup created for your S3 bucket. The bucket's own location doesn't change this.

Once there, confirm that each `AssumeRole` call into those roles comes from the Anthropic AWS account your setup file named, which is `804820989669` in the Claude Console's setup files. Report any other caller to your Anthropic account team.